**Q: I've never made a plugin. What will Claude want to know from me at the very start?**

Under Anthropic's create-cowork-plugin skill, the first of five phases is Discovery, whose goal is to understand what you want to build and why. Claude is told to ask about four things: what the plugin should do and what problem it solves, who will use it and in what context, whether it integrates with external tools or services, and whether a similar plugin or workflow exists to reference. It should ask only what is unclear, skipping anything your initial request already answered. Before moving on, Claude summarizes its understanding and confirms it with you. The phase produces a clear statement of the plugin's purpose and scope.